**My lookup table has no entry for the element ID that came in with a click. Is "element not found" a good enough reply?**

You can do better by naming the ID and the way out. In the Claude API's browser use tool (`browser_toolset_20260801`), IDs like `ref_3` are element references, and one can be stale or simply unknown to your executor. Return an error result whose text identifies the reference and says how to recover:

```json
{
  "type": "tool_result",
  "tool_use_id": "toolu_01D7FLrfh4GYq7yT1ULFeyMV",
  "toolset_name": "browser",
  "is_error": true,
  "content": "Error: ref_3 is stale or not found on the current page. Re-read the page to get fresh references."
}
```

The first sentence tells Claude which reference failed, and the second points it to re-reading the page. Leave `browser_state` off this result, as with any error.